**What is the Kowalah plugin for Claude, and who is it meant for?**

Kowalah is a plugin listed in the Claude marketplace on claude.com. Its listing names its audience directly: marketing team leaders who are rebuilding how their team works. The listing describes a plugin that gives such a leader a reference process for their function, drafts plans, briefs or replies for a current project, and bundles a connector with a set of skills on topics such as campaign planning, content production and customer interviews. The marketplace page offers an "Add to Claude" link.